**Testing a regional Claude model on Bedrock from a shell**

No SDK is needed to try US regional routing for Claude on Amazon Bedrock (`bedrock-runtime`). With AWS credentials in `AWS_ACCESS_KEY_ID`, `AWS_SECRET_ACCESS_KEY` and `AWS_SESSION_TOKEN`, cURL alone can make the call:

```bash
curl https://bedrock-runtime.us-west-2.amazonaws.com/model/us.anthropic.claude-opus-5-6/invoke \
  --aws-sigv4 "aws:amz:us-west-2:bedrock" \
  -u "$AWS_ACCESS_KEY_ID:$AWS_SECRET_ACCESS_KEY" \
  -H "x-amz-security-token: $AWS_SESSION_TOKEN" \
  -H "content-type: application/json" \
  -d '{
    "anthropic_version": "bedrock-2023-05-31",
    "max_tokens": 1024,
    "messages": [{"role": "user", "content": "Say hello"}]
  }'
```

The key pair goes to `-u`, joined by a colon, and the token goes in the `x-amz-security-token` header. The region `us-west-2` appears twice, once in the hostname and once in the value of the `--aws-sigv4` option.